Workflow runs in Claude Managed Agents (beta) are open to your guidance even though the agent writes the program that they execute. You guide a run by telling the agent how the work should be done. Two examples of what you can direct are how the run splits the work and what it does when one of its agents fails.